An owner of a Claude Team or Enterprise organization who wants to allow or block members from having Claude coordinate between Excel, PowerPoint, Word, and Outlook goes to Organization settings, then Products, then Office Agents. The control on that page is labeled "Let Claude work across apps". It is a different setting from "Let Claude work across files", the per-device toggle found in each add-in's own Settings.